**If an AI-written handout reads well, can I skip checking it?**

No. Claude Academy's "AI Fluency for K-12 Educators" course states that Discernment isn't optional. Discernment is its term for judging what the model gave you, and the course tells teachers to evaluate AI outputs when accuracy matters.

It names two practical moves. One is to flag claims that need verifying. The other is to ask for citations. With a science handout, for example, you could mark each factual statement you want to confirm before students see it, or ask the AI tool to cite support for those statements. How smoothly the handout reads is a separate matter from whether its content is correct.